Speech work and language work go to different services in the Claude Cookbook's ElevenLabs voice assistant notebook, so the Python code builds one client object per service, each with its own key. Calls that generate Claude's replies go through `anthropic_client`. Transcription and speech synthesis go through `elevenlabs_client`, which is also pointed at an explicit `base_url`. With the keys already stored in variables, the constructors are `anthropic.Anthropic` and `elevenlabs.ElevenLabs`:

```python
anthropic_client = anthropic.Anthropic(api_key=ANTHROPIC_API_KEY)

elevenlabs_client = elevenlabs.ElevenLabs(
    api_key=ELEVENLABS_API_KEY,
    base_url="https://api.elevenlabs.io",
)
```